A Claude Code user in auto mode behind an LLM gateway may be asked to approve actions, or see them denied, well ahead of the February 16, 2027 cutoff for Claude Code's own classifier requests. In a terminal the prompt reads `Auto mode can't check actions in this session, so this one needs your approval`. These prompts or denials take the place of the classifier requests that would otherwise check the action, and no setting of `CLAUDE_CODE_AUTO_MODE_SERVER` changes that.